**Four breakpoints pass, five fail**

Four prompt caching breakpoints is the most that a request on a Claude message thread (beta, `thread` parameter) accepts. A fifth causes a 400 rejection before the model runs. To get past it, cut the breakpoints down to 4 or fewer, or send the full conversation without `thread`. The error details identify this case with the code `thread_unsupported_request` and the value `cache_control`:

```json
"details": {
  "error_code": "thread_unsupported_request",
  "unsupported": ["cache_control"]
}
```